**Credentials and Zoom's Probe SDK**

The partner-built Zoom plugin in the GitHub repository anthropics/knowledge-work-plugins is a Claude plugin for planning, building and debugging Zoom integrations. Its probe-sdk skill includes a reference on environment variables for Zoom's Probe SDK, which runs diagnostic probes. The reference opens with a point about credentials: the Probe SDK does not require Zoom Marketplace credentials for core diagnostics. Under the heading for required `.env` keys, the entry reads "None required by the SDK itself."

Two pieces of guidance accompany that point. The first concerns placement. Because no OAuth credentials are required, the plugin's reference considers the Probe SDK suitable as a lightweight preflight page before auth-sensitive flows, meaning a page that comes ahead of the steps that depend on authentication. The second concerns what an application asks for. Developers are told not to require `ZOOM_CLIENT_ID`, `ZOOM_CLIENT_SECRET`, or account-level OAuth tokens for core Probe diagnostics.

An application can still carry configuration for the Probe SDK. The reference names five `.env` keys, all of them optional:

- `PROBE_JS_URL`
- `PROBE_WASM_URL`
- `PROBE_DOMAIN`
- `PROBE_DURATION_MS`
- `PROBE_CONNECT_TIMEOUT_MS`

These five are described as app-level conventions. They belong to the application that uses the Probe SDK, and the SDK itself demands none of them.